**Q: I already know basic function calling. Does the tool material in Claude Academy's Vertex AI course go past a single tool call?**

It does. "Tool use with Claude", a module of the Claude Academy course "Claude with Google Cloud's Vertex AI", begins with the fundamentals: tool functions, tool schemas, handling message blocks and sending tool results. From there it covers multi-turn conversations with tools, implementing multiple turns and using multiple tools. The later lessons turn to specific tools and uses, namely the batch tool, tools for structured data, the text edit tool and the web search tool. A quiz on tool use with Claude ends the module.